Software development requires collaboration and shared understanding across teams, and for that reason code review will stay essential however sophisticated AI grows. This belief comes with an expectation that writing code and reviewing it will become less distinct as AI reshapes workflows. Anthropic's case study adds that demand for review tools rises as AI lets more people, non-developers among them, write code. The company holding the belief and the expectation is cubic, a Claude-powered code review platform.